A WIF token carrying the `workspace:manage_tunnels` scope, sent together with the header `anthropic-beta: mcp-tunnels-2026-06-22`, is the combination that a new MCP tunnel integration should use. The two go with `/v1/tunnels` on the Claude API. The earlier pairing of `org:manage_tunnels` and `mcp-tunnels-2026-05-19` belongs to the deprecated Admin API endpoint Get Tunnel Certificate and keeps existing integrations running only during the migration window.